Claude Duet is an app that Anthropic describes as being for busy professionals. In it, Claude comes to the user first, acting as a proactive agent for work. A product update from Anthropic says Claude Duet is out of research preview and available with no waitlist in more than 150 countries for Pro, Max, Ultra, and Team plans. The same update says Anthropic is working to bring it to the EEA, the UK, and Switzerland next.